# Edge Cases in Parsing `.claude/plugin-name.local.md`

A Claude Code plugin settings file has YAML frontmatter, enclosed by `---` lines, followed by a markdown body. The parsing guide in the plugin-dev toolkit's plugin-settings skill (anthropics/claude-plugins-official) reads these files with `sed`, `grep` and `awk`, and it identifies four places where line-based parsing needs care. In the code below, `FRONTMATTER` holds the extracted frontmatter text.

The first is quoting. To YAML, `value`, `"value"` and `'value'` are the same string, so a bash parser should remove surrounding quotes of either kind. Two `sed` stages do this, one for double quotes and one for single quotes:

```bash
VALUE=$(echo "$FRONTMATTER" | grep '^field:' | sed 's/field: *//' | sed 's/^"\(.*\)"$/\1/' | sed "s/^'\\(.*\\)'$/\\1/")
```

A second case is the empty field. A setting may be missing altogether, or it may appear as `field1:`, `field2: ""` or `field3: null`. The guide substitutes a default when the parsed value is an empty string or the word `null`:

```bash
if [[ -z "$VALUE" ]] || [[ "$VALUE" == "null" ]]; then
  VALUE="default"
fi
```

Special characters form the third case. A message can contain a colon (`"Error: Something went wrong!"`), a path can contain spaces (`"/path/with spaces/file.txt"`), and a field can hold a regular expression (`"^[a-zA-Z0-9_]+$"`). The guide's rule for these values is to always quote shell variables when using them, as in `echo "Message: $MESSAGE"`.

The last case concerns the body, which may itself contain a `---` separator. According to the guide, extraction with `awk '/^---$/{i++; next} i>=2'` still handles such a file correctly, because only the first two `---` markers delimit the frontmatter.